**Organization Billing role across Workspaces**

The organization-level Billing role in the Claude Console gives its holders visibility across all Workspaces. Three kinds of values are visible to them in every Workspace: cost, usage, and limits. This cross-Workspace permission is for viewing those values, and it comes from holding Billing at the organization level.